**How to validate an external key with curl**

This procedure uses the Validate External Key endpoint of the Claude API's beta organization API to test an external key config against your KMS.

1. Find the ID of the External Key you want to check and store it in `EXTERNAL_KEY_ID`. The ID is the endpoint's only path parameter, `external_key_id`, a string of at most 2048 characters.

2. Send a POST with no body to `/v1/organizations/external_keys/{external_key_id}/validate`, authenticated with your Anthropic API key as a bearer token:

```bash
curl https://api.anthropic.com/v1/organizations/external_keys/$EXTERNAL_KEY_ID/validate \
    -X POST \
    -H 'Content-Length: 0' \
    -H 'anthropic-version: 2026-10-21' \
    -H "Authorization: Bearer $ANTHROPIC_API_KEY"
```

The `Content-Length: 0` header marks the body as empty. The `anthropic-version` header is an optional string for this endpoint; the command above sets it to `2026-10-21`.

3. Read the JSON object that comes back. It has three fields. `type` is always `"external_key_validation"`, which is also its default value. `status` is either `"success"` or `"failure"`. `error` holds a message or null.

If the key passed, `status` is `"success"` and `error` is null. If it did not, `status` is `"failure"` and `error` explains the problem.